**Q: A friend told me Fever Event Discovery only finds concerts, and only if you give it a city name. Is that how it works?**

No, your friend's description is too narrow on both counts. According to its Claude marketplace listing, Fever Event Discovery searches events by city, date, location or keyword, so a city is one of four ways to search. The range of events is also wider than concerts: the listing names concerts, shows, festivals, immersive experiences "and more". A person hoping to find a festival or an immersive experience is therefore within what the listing says the search covers.